Overnight, the score for a subtitle-translation tool built on Claude fell sharply although the prompt had not changed. The results file shows dozens of zeros, and the matching outputs are missing because the API calls failed.

The eval's runner, the script that sends each test input through the app, treated a failed call as a bad translation. An API error belongs in the results as `status: error`, and it should never land as `grade: 0`. A zero grade says the app answered badly, while an error status says no answer was produced to grade.

The way to confirm this behavior is to induce an API error on purpose before the full paid run and read the row that the runner writes. If the row carries `grade: 0`, the runner gets fixed first. The check takes minutes.